Measuring how much reasoning a Claude API application loses to its own history edits requires two outcomes on each test request: the preserved-thinking check has to be enforced, and the response has to report on it. A small slice of test traffic is configured for both, with no request left out. Each one sends the beta header `anthropic-beta: thinking-binding-controls-2026-08-01`, and each one states the behavior outright in the body by giving `thinking.block_binding.prefix_mismatch_behavior` the value `"drop_block"`.